Bankers who need a company profile for a pitch book, a set of deal materials or a client presentation often call that document a strip profile. Producing one as 1-4 information-dense slides, arranged in quadrant layouts and carrying charts and tables, is the job of a skill named fsi-strip-profile. Anthropic ships it inside the investment-banking plugin of the anthropics/financial-services repository on GitHub.